**If I omit `send_as`, how does the key reach my gateway?**

It travels as `Authorization: Bearer <key>`. That is what a self-hosted Claude Managed Agents server sends when `inference.credentials` has no `send_as`. If your gateway reads bearer tokens from the `Authorization` header, you can leave the setting out.

For a gateway that looks for the key somewhere else, name that header:

```yaml
inference:
  credentials:
    supplier: env
    env: { var: LLM_GATEWAY_KEY }
    send_as: { header: x-api-key }
```

Here the server reads the key from the `LLM_GATEWAY_KEY` environment variable and places it in the `x-api-key` header instead of the `Authorization` header.